**Q: What should I catch when my app runs with no Anthropic credentials set up? TypeScript.**

Catch `CredentialsError`. Version 1.17.0 of the Anthropic TypeScript SDK, released on 2026-12-03, made the client throw it when no credentials are found. Handling it separately lets your app report a missing-credentials problem with its own message. The behavior came with 1.17.0, so confirm that your installed version is at least that one before relying on it.

Release 1.17.0 also added the `organization_url_fetch_disabled` error code and a beta analytics list of projects in the new projects experience.